**What exactly do I get back from a memory version lookup?**

*When I retrieve a memory version on Amazon Bedrock, is the response the memory's entire history or something narrower?*

It is narrower. The Retrieve a Memory Version endpoint in the beta Claude API on Amazon Bedrock returns a single `BetaManagedAgentsBedrockMemoryVersion` object. That object is one entry in a memory's history, and it records a single change along with who made it.

In the example response, `operation` is `"created"`, `created_at` is `"2026-03-15T10:00:00Z"`, and `created_by` describes the actor behind the change. A memory gains one version for every change made to it, so a memory that has changed several times has several of these objects, each with its own `memver_...` ID.